**Removing Claude Code that was installed with Homebrew**

Before removing a Homebrew copy of Claude Code, work out which cask it came from, because the uninstall command names that cask. A person who chose the latest cask runs `brew uninstall --cask claude-code@latest`. Someone on the stable cask leaves off the `@latest` suffix and runs `brew uninstall --cask claude-code`. Both commands pass the `--cask` flag to `brew uninstall` and differ only in the cask name.